Resumable Messages, in beta on Claude Platform, address reasoning that outgrows one request. Thinking, Claude's work on a problem before it answers, counts toward `max_tokens`, and a long stretch of it can consume the whole limit before any answer begins. With this feature, Claude continues the same reasoning in another request. It sits beside two other responses to cut-off answers: raising `max_tokens` and lowering effort.